**Q: My teammate gets a claude.ai link after `claude plugin eval`, but I only see a file path. Is something broken? Can she turn the link off?**

Nothing is necessarily broken. When a suite finishes, Claude Code prints a `Report:` line with a path inside the plugin, in the form `evals/results/<timestamp>/report.html`. The extra `Published:` line with a claude.ai URL shows up only when the account is able to publish reports. If you don't have that line, open the `Report:` path to see the results. Your teammate can keep her report local by passing `--no-publish` on the next run:

```bash
claude plugin eval . --no-publish
```